To learn how her crop-advisory service signs in to the Claude API, a developer wrote a startup script that prints which environment variables are set. She still has to reason out which one the Anthropic SDK picks.

The CLI answers this directly:

```bash
ant auth status
```

The command reports the winner of the credential precedence chain, the ordered list of places where the SDK looks for a credential, taking the first it finds. Run it from inside the workload, so that it reflects that environment. Inspecting the SDK's debug logs is an alternative.

Either check tells her whether the service uses a static API key or Workload Identity Federation, which exchanges an identity provider's JWT for a short-lived Anthropic token. When `ANTHROPIC_API_KEY` is still set, expect the key to win, since it ranks above the federation tiers.